**Q: If the server denies a custom tool call on my Bedrock agent, I believe my client can just skip it without sending back an error. Correct?**

Correct. For a custom tool (`tools.custom`) of the Anthropic Terraform provider's `anthropic_beta_bedrock_agent` resource, a Managed Agents agent on Amazon Bedrock, a deny decision means the client does not run the tool. The server closes the call with an error result itself, and the agent continues.

Should your client send a result for that id anyway, it has no effect. You can spot the denial in `evaluated_permission` on the call's `agent.custom_tool_use` event, where the server reports its evaluation of the tool's `permission_policy` for each call.